**What is the Kit thing in the Claude marketplace? I've never heard of Kit.**

Kit is an email marketing service built for creators. Its entry in the Claude marketplace is the Kit MCP, which links Claude to a Kit account so that email work can be done from a conversation with Claude. According to the listing, a user can analyze how a newsletter is performing, draft emails and schedule them, manage subscribers and the tags attached to them, and build sequences. The listing has an "Add to Claude" button for connecting it.